**My meeting briefs from Claude Cowork come out bland. I just ask it to "prep me for next week." Shouldn't that be enough?**

A request that vague leaves Claude without a list of what to look up. Name the sources in the prompt. For example, after asking Claude to look at next week's calendar, write: "For each meeting, pull the context: the last time we met, related Slack threads, attached or mentioned docs, and open items I owe them." Those four items tell Claude exactly which sources to chase for every meeting, and the resulting brief is grounded in them rather than generic. Add a connector in Claude Cowork for each tool you want Claude to pull from, such as Slack.